Before deploying a warehouse inventory bot, an engineer wants quick proof that the container really holds the upgraded Claude library and not a leftover older release. Making a real API call just to find out seems excessive.

A single command answers the question for the `anthropic` Python SDK 1.x:

```bash
python -c "import anthropic, httpx2; print(anthropic.__version__)"
```

It imports `anthropic` together with `httpx2`, then prints the installed SDK version. The second import matters because 1.x moved its HTTP layer from `httpx` to `httpx2`, the maintained fork of that library. A clean run showing a 1.x version confirms that both packages import correctly.

The command applies once 1.x has been installed in the environment, which needs Python 3.10 or later. It covers imports and version; missed call sites in the bot's own code are found by a type checker.